**How to collect and record confirmations in a Claude for Manufacturing skill**

Any skill in the Claude for Manufacturing plugin (repository anthropics/claude-plugins-official) that has an approval gate follows `shared/approval-gates.md`. That shared file defines what a user's yes covers under the plugin's rule that nothing is applied, sent, written or published without one. These steps follow its instructions for gathering approvals and writing them down.

1. **Ask singly.** When many things need confirming, put them to the user one at a time. A table of fourteen rows with "confirm or correct each line" gets one "looks fine," which confirms none of them, and rows that nobody read are the ones that end up joined wrong.

2. **Record only what was confirmed.**

3. **Sort a blanket yes before acting.** If the user says "assume the same for everything else," apply the classes of fix that this conversation has already displayed with rule, count and example rows. Present any other class and ask. Leave duplicates, orphans and one-sided records alone, since they have no automatic fix and no yes applies them.

4. **Report what changed.** List every applied class with its count, and say that the verbatim values are kept so the work can be undone.

5. **Get the name from the person.** An approval record, whether of a quote released, a part model confirmed at Gate 3 or a supplier chosen, names whoever said yes. Ask in the same turn if they have not said.

6. **Never borrow a name.** The session account, an email address and git config are all ruled out. A person who declines to give a name is recorded as `not given`.